`end_turn` is the `stop_reason` of a response in which Claude finishes speaking and makes no tool call. With async tools on the Claude Messages API, where slow calls are answered with `status: "running"` and resolved later, Claude can return such a response while a call is still open. It may do so to answer the user, or to report on one finished call while a second one continues. This is an ordinary step in the conversation, and the work is not over.